How does a team cutting the cost of a Claude app know when to quit tuning? A search measured against an eval could keep trying prompts, effort levels and models indefinitely, so each lever carries a defined endpoint. One endpoint covers prompt rounds, another covers effort reductions, a third covers the walk across model and effort combinations, and a fourth covers the search as a whole. Together these endpoints are the stopping rules of the cost-reduction search, which aims for lower cost without giving up quality.